**One sandbox container per session on your own machine**

When an agent session runs on a self-hosted Claude Managed Agents development setup, it runs inside a sandbox container of its own. A set of workers is what runs sessions this way. Alongside those workers sit the server and its PostgreSQL database. All three pieces start together on one host, and together they make up the Docker Compose stack, which Anthropic provides for development use.